# The `/cwc-setup` command in Agent Battle

Agent Battle is a 45-minute hands-on workshop on Claude Managed Agents, published as a demo in the anthropics/cwc-workshops GitHub repository. Participants configure an agent that runs in Anthropic's cloud and drives a local Minecraft bot. The Claude Code command `/cwc-setup`, defined in `agent-battle/.claude/commands/cwc-setup.md`, installs and starts the stack this needs: dependencies, Minecraft server, bot and relay. Its stated job for Claude is to take a participant from a fresh clone to `▸ ready` with no manual debugging on the participant's part, adapting as it goes because "every machine is a little different."

Work begins with a check of two environment variables. `PARTICIPANT` holds any unique name the person picks, and `MINECRAFT_EULA` records acceptance of the Minecraft license agreement. Claude is told not to proceed until both are exported. A third variable, `ANTHROPIC_API_KEY`, is the participant's own key from console.anthropic.com, and it is optional if the environment has SDK OAuth or workload-identity auth.

The license variable carries a special rule. Its value must be `accept`, and Claude is to show the participant https://www.minecraft.net/eula and ask whether they agree. Claude must not set the variable for them or assume agreement. A participant who agrees runs this personally:

```bash
export MINECRAFT_EULA=accept
```

The command also restricts Claude to setup. It forbids editing `my_agent.py`, the file where the participant configures the agent, and forbids suggesting what to put in `AGENT["system"]`, on the grounds that this is the workshop itself. Claude is not to run `python3 my_agent.py` on the participant's behalf, and it must never echo the value of `ANTHROPIC_API_KEY` into the chat.